**One message shows the app's colors and no error appears**

Sometimes a heading, tool row, or message bubble in the Claude Desktop app's Code tab ignores the colors that a Claude Code mod set, and the transcript shows nothing wrong. One cause is text that is too close in color to what's behind it. The app falls back to its own colors for that element, while the mod's `$.theme.set` call raises no error. Spread the two colors further apart and test in light mode as well as dark mode. The threshold is a contrast ratio of 3:1.